# How Skills and Subagents Limit Context Use in Claude Code

Claude Code is Anthropic's agentic assistant that runs in the terminal. Its context window holds conversation history, file contents, command outputs, CLAUDE.md, auto memory, loaded skills and system instructions, and it fills up as a session goes on. Compaction summarizes the conversation once space runs short. Skills and subagents go further, because they control what enters the window in the first place.

**Skills load in two stages.** When a session starts, Claude sees the description of each skill. The complete content of a skill is brought into context only at the moment the skill is used. An unused skill therefore contributes its description and nothing more.

**The description can be withheld as well.** A skill that you always invoke by hand does not need to be advertised to Claude. Setting `disable-model-invocation: true` on such a skill keeps its description out of context until you need it. When someone else wrote the skill, the `skillOverrides` setting achieves the same result from your settings.

**Subagents use a separate window.** A subagent does its work in a context window of its own, and it normally begins fresh, without your conversation. The exception is a fork, a subagent that begins with a copy of the conversation up to that point. In both cases the subagent's tool calls never land in your main context. Claude receives a summary once the subagent is done.

To see what currently occupies the window, run `/context`.